**Q: My understanding is that the ip-legal oss-review skill won't rule on the disputed copyleft questions itself and passes them to a lawyer. Is that right?**

Yes. The oss-review skill in the ip-legal plugin of Anthropic's claude-for-legal repository includes a copyleft-trigger analysis, which asks whether the way a team uses a dependency sets off the license's copyleft obligations. When that analysis turns on a contested question, the skill tells Claude to flag it for attorney review and surface the factors cutting both ways. It names three such questions: AGPL's "interacts over a network," GPL-3.0's "conveying," and the scope of LGPL linking. The attorney therefore receives the considerations on each side along with the flag.